**`compact_20260112` + message threads: supported? Which platforms?**

Supported in one form, on three platforms. Message threads are the beta Messages API feature (header `message-threads-2026-08-12`) that holds a conversation on the server so that you send only new messages. A thread accepts a single form of the `compact_20260112` edit, which is compaction at a token threshold: the API writes the summary once the conversation reaches that threshold. You can use it on the Claude API, on Claude Platform on AWS, and on Claude in Microsoft Foundry.

Compaction on demand is not available with threads. If neither the accepted form nor those platforms fit your case, write the summary in your own code and send it as an ordinary message in a new create request, which works wherever threads do.